**Picking a worker for self-hosted Claude Managed Agents. We're a Go shop and need memory stores. SDK or CLI?**

Choose the SDK worker. On self-hosted Managed Agents environments, `EnvironmentWorker` is the component that downloads and syncs memory stores, and it is available in Python, TypeScript and Go. The `ant` CLI worker does not mount memory stores.

A memory store (public beta) is a collection of text documents that persists across sessions. `EnvironmentWorker` places each attached store at `/mnt/memory/<store-name>/` as a local copy and reconciles it with the store on an interval. One platform exception applies whichever worker you run: memory stores are not available on self-hosted environments on Claude Platform on AWS or Claude Models on Google Cloud (Anthropic managed).